Lena uses a free Claude account and has several workspaces left over from a finished home renovation. Free users can create at most five projects, and she wants to clear out one she will never open again while looking at the full list.

She can delete a classic project straight from the "Projects" page at claude.ai/projects. First she locates the project on that page. Next she clicks the three dots ("..." button) in the upper right corner of the project and picks "Delete" from the menu that appears. A pop-up asks her to confirm, and she clicks "Yes, delete." The deletion is permanent, so the project's chats, files and instructions cannot be restored. An archived project has to be unarchived before "Delete" is available, and a project she might want again should be archived instead.